**Q: In my experience, hitting the claude.ai usage limit during a Claude Code dynamic workflow kills whichever agents were running. Is that still how it goes?**

That's the behavior on earlier versions. From Claude Code v2.1.271, or v2.1.319 in the Desktop Code tab, an eligible run pauses instead of failing the agent. Agents that hit the limit wait for the reset, no new agents start, and shortly after the reset the waiting agents run again and the run continues unattended.

Eligibility has conditions, including a claude.ai subscription without usage-based billing, a supported session type, `autoContinueAtUsageLimit` turned on, a reset within 24 hours, and fewer than two earlier waits. If any condition isn't met, the affected agent fails.